Unless the setting changes, a prompt for a UGC (user-generated-content) avatar edit should not use "Create an image of...", "Render a scene where...", "Build a composition...", "Produce a photo-realistic...", "Compose a vertical 9:16 frame..." or "Generate a UGC creator selfie video frame...". Each asks for a fresh image rather than a change to the creator's photo. They are marked as compose-style triggers in the verb library of the QuickDesign skill, part of the quickdesign plugin in anthropics/claude-plugins-community.